**How to edit an existing Word file with Anthropic's docx skill**

These steps follow `skills/docx/SKILL.md` in the `anthropics/skills` repository, with script paths relative to the skill's directory.

```bash
python3 -c "import sys,zipfile; zipfile.ZipFile(sys.argv[1]).extractall('unpacked')" doc.docx
python scripts/merge_runs.py unpacked/
# edit unpacked/word/document.xml in place
(cd unpacked && rm -f ../out.docx && zip -XrDy ../out.docx .)
python scripts/office/validate.py out.docx --original doc.docx
```

**Step 0: convert if needed.** An old `.doc` file first goes through `python scripts/office/soffice.py --headless --convert-to docx file.doc`.

**Step 1: unpack.** Python's `zipfile` does the extraction. The skill treats a docx from external parties as untrusted and rejects `unzip` because it restores symlinks.

**Step 2: merge runs.** A run, `<w:r>`, is an element holding a stretch of text. Word fragments text into many of them because of revision ids and spell-check markers, so a phrase visible on the page often cannot be found as one string in the XML. `merge_runs.py` coalesces neighbouring runs with identical formatting and leaves content and rendering unchanged. It also accepts a file: `python scripts/merge_runs.py doc.docx -o merged.docx`.

**Step 3: edit.** Change `word/document.xml` in place, and do not reformat or pretty-print it. When redlining (marking edits as tracked changes), wrap runs in `<w:ins>` or `<w:del>` carrying `w:id`, `w:author` and `w:date`. Deleted text goes in `<w:delText>`, not `<w:t>`.

**Step 4: re-zip** from inside the unpacked folder with `zip -XrDy`.

**Step 5: validate.** `validate.py` performs XSD checks, and `--auto-repair` fixes common issues. After redlining, add `--author "<the name you redlined under>"`, which depends on `--original`. It reports text that changed with no `<w:ins>` or `<w:del>` around it, an easy slip that does not show in the accepted view.